Traditional software waits for a human to give it input, whereas an AI agent reasons through a problem, decides what to do and acts on its own, on tasks as varied as multi-step coding workflows and cross-functional business processes. Anthropic drew this contrast when it said that agents had, within the preceding several months, gone from being experimental to being production infrastructure for enterprises. The statement appears in the foreword of Anthropic's 2026 State of AI Agents Report.